A developer of a warehouse shift-scheduling app maintains a reference sheet of facts about each vendor feature. For the US health-privacy column she has one row for Claude's agent service and another for the variant whose tools run on her own servers. She suspects that the second row might have a different answer.

Both rows get the same entry. Claude Managed Agents is not eligible for HIPAA, and that status applies to all Managed Agents sub-features. Self-hosted workers, the processes that claim sessions and run tool calls on your infrastructure, are one of those sub-features, so hosting the sandbox herself changes nothing here. Zero data retention (ZDR) differs on this point: it has an exception for self-hosted Managed Agents under Legacy ZDR, while HIPAA has none. She can mark the whole of Managed Agents, in beta on the Claude API and Claude Platform on AWS, as HIPAA "not eligible".